Every night at two, Amara's job runs an agent that tidies a repository while the whole team is asleep. If the agent asks for approval of an action, no person is there to reply. She wants those questions answered with a no, yet she also wants auto mode's classifier, which judges permissions in `auto` permission mode, to keep working. The Claude Agent SDK for TypeScript added an option for this case in version 0.3.259:

```ts
permissionPrompts: 'none'
```

The option auto-denies permission prompts in sessions with nobody to answer them, and it does so without disabling auto mode's classifier. Amara sets it on the nightly session only. Her daytime sessions, where a colleague is present to respond to prompts, leave the option out.